A backend engineer at a ticketing startup is building the signup service that registers each event organizer with Anthropic. He assumes the job needs the highest level of access and files a request for an Admin API key.

He can withdraw it. User profiles on Claude Platform, the records that attribute traffic to individual end customers, don't require an Admin API key. Two kinds of credentials are involved:

- **Creating and managing user profiles:** an access token for the organization that serves the end customers, with the `workspace:developer` scope. Workload Identity Federation is one way to get it. The credential must also have the developer role or higher.
- **Sending user profile IDs:** any credential from the same organization that can call the Messages API.

The signup service needs the first kind. The chat service that answers organizers' questions can keep its existing Messages API credential from that organization.